**The Splice connector for Claude**

The Splice connector links Claude to Splice and lets users search Splice's catalog of royalty-free samples without leaving Claude. Anthropic announced it in the Claude changelog as one of the new connectors for creative tools, a set that also covers Ableton, Resolume Arena and Wire, Blender, and others. Catalog search is the function the announcement gives for Splice, since what a connector does depends on its tool.